Owen works at a brewery whose slides normally carry the main brand's look. This week he's pitching a seasonal product line with its own fonts and colors, and his plan was to generate the slides and recolor each one by hand.

Claude Slides, which builds decks in a conversation with Claude, lets him pick the look for a single deck. A design system is what gives Claude a brand's fonts and colors, and Claude normally uses a default one: the person's own if set, otherwise the organization's unless the person has turned that off.

With the seasonal line's design system set up in Claude, Owen opens **+ > Design system** in the message box and chooses it. He needs to make that choice before he sends the request for the deck.